Lucía maintains a Model Context Protocol (MCP) server for a chain of bike repair shops. She wants to adopt modern MCP (revision `2026-07-28` and later, where requests carry version and capabilities in `_meta`), but the shop tablets run a legacy client that opens with the `initialize` handshake of revision `2025-11-25` or earlier, and they will not be updated soon.

Today's setup, a legacy client with a legacy server, works according to the legacy revision; the `2026-07-28` versioning rules leave that pairing out of scope. For the upgrade, Lucía should build a dual-era server, one that supports both modern and legacy versions. It answers `initialize` and serves the tablets according to the negotiated legacy revision. Going modern-only would break them, since a legacy client fails against a modern server.